# Worked example: a weekly slide deck as a Claude Cowork project

Priya prepares a slide deck for her transformation team's meeting every week. A recurring deliverable is one of the streams of work that fit a Claude Cowork project, along with a client account and a launch or initiative. A project is a workspace for one such stream.

**Creating it.** Priya clicks **Projects** in the sidebar, then **New project**, and picks the starting option that makes setup easiest. The working folder, instructions and connectors can all be changed at any time, so she doesn't need to settle them for good now.

**Knowing the parts.** Of a project's four parts, Priya can set up three: instructions, scheduled tasks and context. Claude builds the fourth, memory.

**Writing instructions.** Project instructions resemble global instructions (the brief for every Cowork session), but they are scoped to this project only. Priya writes:

> This project is for our weekly transformation team meetings. The purpose is to gather data from across the organization and distill it into a slide deck each week.

**Scheduling a run.** Scheduled tasks are recurring runs that belong to the project. From a conversation inside the project, Priya sets up a Friday status pull. It runs with the project's context every time. She could add a pre-meeting brief or an end-of-month rollup in the same way.

**Working week to week.** Each week's deck is a new conversation in the same project, and it automatically builds on the insights from the cycle before.